"Which of our installs can let the agent multitask?" asks the product owner of a chemistry-inventory tool for school labs. The tool is built on Claude Managed Agents and runs in several different setups.

The feature in question is async tools (`async_tools` set to `{"type": "enabled"}` at session creation), which let the agent keep working while tool calls run. Leave them off in three situations:

- The install runs on Amazon Bedrock.
- The install uses a self-hosted Claude Managed Agents server.
- The agent's model doesn't support async tools.

One install uses a self-hosted sandbox, and the team nearly crossed it off by mistake. A self-hosted sandbox is not the same as a self-hosted server, and the second item refers to the server. The async tools docs list the supported models and platforms. An unsupported model makes the create fail with a 400 and the error code `async_tools_unsupported`.